An elementary principal likes the idea of a tutor that talks with students but dislikes the idea of a program improvising sentences to a child. She asks how a conversation can feel responsive when someone still controls what gets said.

Amira, the AI reading tutor from Amira Learning, handles this with a closed-loop design, meaning that it picks from replies prepared in advance. Ran Liu, Chief AI Scientist at Amira, explained in Anthropic's case study: "We use a closed-loop system where Amira selects from a curated set of dozens of possible responses after each student turn." Liu added, "These responses are pre-generated and carefully reviewed offline using Claude."

According to Liu, the design "enables dynamic and engaging interactions while maintaining strict control over educational quality and safety."